**Two candidate explanations in Kenta Yamamoto's 30 days with Claude Code sub-agents**

Kenta Yamamoto, Co-Founder and Chief Innovation Officer at primeNumber, spent 30 days fully committed to Claude Code sub-agents. His account of that period sets two things against each other: the agent, and the data layer that feeds it.

On the agent side, Yamamoto's conclusion is that it was not the real unlock. On the data side, he found that the layer supplying information to the agent was what made the difference. This is his own finding from his own 30 days of use.

His circumstances are part of the picture. Yamamoto has a background in engineering, yet he works as a business lead and has no time to write code.

He presents this experience at Code with Claude in a session whose title names both halves of the comparison: "Code less, query more with sub-agents and data." The talk is scheduled on the Founder stage from 14:00 to 14:30 and is given in Japanese. Its description says Yamamoto shares an Orchestrator + Sub-agent pattern that extends past coding work, together with a candid record of both the wins and the misses.